A forum-moderation service already has SDK middleware that retries declined requests on the client. The team adds the `fallbacks` field so that the API retries too, and the SDK raises an error.

Server-side fallback (beta on the Claude API, header `server-side-fallback-2026-07-01`) can't be combined with client-side fallback. Requests that carry `fallbacks` should go through a client with no middleware.

Three other places reject the field:

- **Batch processing** doesn't accept it, so the nightly backlog job leaves it out.
- **Token counting** doesn't accept it. The team counts separately with each model's ID.
- **A fallback credit token** can't share a request with `fallbacks`. A refusal on a request with `fallbacks` can still return a token.